Lena, a sales engineer, logs in at work through her company's single sign-on (SSO), yet Claude Academy displays her personal account, and her new enrollments aren't tied to her employer. Academy links learning to the Claude account, and to the organization within it, that was active when she authorized. She had authorized while on her personal account, so that's where the enrollments were recorded. To have future learning attributed to the company, she signs out of claude.ai, signs back in through the company's SSO, and re-authorizes Academy. This only affects what comes next: existing enrollments and progress remain on the personal account. Those courses can be moved to her organization only if the personal account uses the same email address as her company sign-in.